Wei, a site reliability engineer, maintains a cost dashboard fed by Claude Code telemetry, plus nightly jobs that stop at a dollar limit. His company is about to switch Claude Code from list prices to its contracted rates, and he wants to know which numbers will move.

The change comes from `modelPricing`, a managed setting (Claude Code v2.1.242 or later) that reports spend at rates the organization supplies. Claude Code applies those rates in five places:

- the `/usage` command
- the status line
- the Agent SDK's `total_cost_usd`
- the `--max-budget-usd` limit
- the OpenTelemetry cost metric and events

Wei's dashboard will therefore show contracted figures through the OpenTelemetry data, and his nightly jobs' `--max-budget-usd` limit will be measured at those rates too. With server-managed settings, a session still reports list price until its settings fetch has confirmed the setting.